# Test plan: accepting a proxy or gateway in front of the model provider

Run these cases before you place an intermediary between a self-hosted Claude Managed Agents server and its inference provider.

**Case 1: `metadata.user_id` is accepted.**
Applies to `anthropic`, `foundry`, and `gateway` with `format: anthropic-messages`. Expect each call to carry the identifier from `inference.metadata.user_id`, as shown in the startup log, or `cma-server` if the setting is absent. A rejection blocks acceptance: the field can't be disabled, so every model call would fail.

**Case 2: server-side fallback.**
Applies to `anthropic` with a proxy named in `ANTHROPIC_BASE_URL`. With `inference.model_fallback` (`CMA_INFERENCE__MODEL_FALLBACK`) at its default of `true`, calls include a `fallbacks` field and `anthropic-beta: server-side-fallback-2026-07-01`. If the proxy rejects them, note the status code. On `400` or `422`, expect a second attempt from the server with neither the field nor the header.

**Case 3: thinking binding.**
With `inference.thinking_binding` on, calls include `thinking.block_binding` and the `thinking-binding-controls-2026-08-01` beta. If the provider or gateway refuses either and turns fail, turn the setting off. Inspect the intermediary's traffic as well as turn results, because the server handles some refusals by resending the call without both, and those turns succeed.

**Case 4: creator headers stop at the gateway.**
Applies when `inference.headers` has values such as these:

```yaml
inference:
  headers:
    x-who: { from: creator_subject }
    x-issuer: { from: creator_issuer }
```

Expect the session creator's single sign-on subject and the identity provider's `issuer_url`, or `server` and `cma` for the server API key. Confirm that the gateway uses them for metering only, never to grant access, and strips both before forwarding, since a subject can be an email address. Calls to a provider's own hostname don't carry them.